**Preserved thinking: paths beyond the request builder**

Preserved thinking, on Claude models such as Claude Mythos 5.2, requires that `system`, `tools` and earlier `messages` still match what each replayed `thinking` block recorded. Any path touching those three between two requests of one conversation can break the match. Besides the request builder, these include:

- compaction or truncation
- injected reminders or context
- media handling
- re-rendering a stored conversation on resume
- process restarts and deploys
- plugin or MCP connections
- sub-agent transcripts
- model switching